The pedagogy dial in Anthropic's legal-clinic plugin controls how much of the work the skills do for law students. The cold-start interview calls it "the most important setting" and offers three options: Guide, Assist and Teach. The supervisor's answer is written to the clinic's practice profile in this form:

```
pedagogy_default: assist | guide | teach
```

If the supervisor doesn't pick, the value is `guide`. The setting can later be made per document type with `/legal-clinic:build-guide`.